Something odd shows up in a warehouse robot's dispatch console. Four turns in, the developer's code rewrites a tool definition that Claude has already been given, and the change fails, although a fresh session accepts the same definition.

A likely cause is how the SDK's tool runner (beta) holds the conversation. Where message threads are available, the runner uses one by default. On a thread, the system prompt, the tools, and the fixed parameters can't be edited. Creating the runner without a thread lifts that limit.

Leaving the thread doesn't make every edit safe. On models with preserved thinking, changing the system prompt, the tools, or an earlier message invalidates the later thinking blocks, and the next request can get a 400 error. To change tools, models that support mid-conversation tool changes can use the runner's add and remove helpers (`add_tools()` and `remove_tools()` in Python) with the `inline-tools-2026-09-15` beta, on a platform that accepts it.